**Reference notes: where data goes in Claude deployments on AWS**

Several ways of using Claude on AWS are described by Anthropic in terms of where requests run or where data is kept. These notes collect four of them as they stood at Anthropic's AWS re:Invent announcement.

**On premises.** Claude via AWS AI Factories runs inference entirely in the customer's own data center, which keeps prompts and outputs on premises by default. Anthropic's hypothetical user is a bank whose country requires account records to stay in the bank's data centers. Such a bank could apply Claude to fraud prevention or to anti-money laundering investigations that correlate sensitive financial activity across millions of transactions.

**In a supported geography.** Claude on Amazon Bedrock is AWS's own service through which developers build with Claude models. Anthropic points to it for customers who want inference kept in a supported geography or who want AWS as their data processor. Select models are included in AWS GovCloud (US).

**Through the company's AWS account.** With Claude Desktop on Amazon Bedrock, employees use Chat, Claude Cowork and Claude Code in the Claude desktop app. Requests pass through Amazon Bedrock in the company's own AWS account.

**In the customer's storage bucket.** Enterprise Frontier Safeguards (EFS), a misuse-detection offering then in public beta for eligible customers, is operated by AWS on Amazon Bedrock. The arrangement depends on one step: the customer connects its own Amazon S3 bucket. After that, prompts and responses remain within the AWS boundary in customer-controlled storage, the customer's own team receives the findings, and the customer's data is retained by neither AWS nor Anthropic.